The matter-workspace skill of Anthropic's ai-governance-legal plugin (claude-for-legal repository) does not auto-route outputs. It tells a substantive skill, one that does the legal work itself, which matter folder is active, and not what to put in it; the substantive skill decides where to write. Nor does matter-workspace decide whether reading across client matters is appropriate. On that question its stated behavior toward the `Cross-matter context:` flag is brief: "It reads the flag and obeys."